**Q: Could someone give me the rename list for block-list methods in the Claude Java SDK, v2 to v3? We use both beta and non-beta builders.**

In v3 (API version `2026-10-21`), beta and non-beta share the same names on the builders of `MessageCreateParams`, `StructuredMessageCreateParams`, `MessageCountTokensParams`, and `BatchCreateParams.Request.Params`:

| v2 | v2 beta | v3 |
| --- | --- | --- |
| `addUserMessageOfBlockParams` | `addUserMessageOfBetaContentBlockParams` | `addUserMessageOfContentBlockParams` |
| `addAssistantMessageOfBlockParams` | `addAssistantMessageOfBetaContentBlockParams` | `addAssistantMessageOfContentBlockParams` |
| `addSystemMessageOfBlockParams` | `addSystemMessageOfBetaContentBlockParams` | `addSystemMessageOfBlocks` |

The system method breaks the pattern, and outside beta it takes `TextBlockParam` blocks rather than `ContentBlockParam`, so don't rename it blindly.

On the content class, the `BlockParams` part of the name (`BetaContentBlockParams` in beta) becomes `ContentBlockParams`. That applies to `ofBlockParams`, `blockParams()`, `isBlockParams()`, `asBlockParams()`, and the visitor's `visitBlockParams`. For example, `isBlockParams()` becomes `isContentBlockParams()`.